**Our nightly job summarizes documents with Claude and sometimes stores empty results. The web app never has this problem, and we set up fallback months ago. Why the difference?**

Check whether the nightly job has fallback of its own. Fallback, which sends a refused request to another model, covers only the request path where you set it up. If a safety classifier declines one of the job's requests, the Claude API returns HTTP 200 with `stop_reason` set to `refusal` and no answer or a partial one, which would explain empty results without errors. Background workers need their own fallback, and so do retry handlers, subagents and model calls made inside your tools. List every place your code calls Claude and cover each one.